**A credential check script meets a grant**

A script that sends each vault credential to be validated will get HTTP status `400` whenever the credential has type `wag`. The error arises because the endpoint is unable to test this credential type, which self-hosted Claude Managed Agents uses for workload authorization grants, a beta feature. Such a script should skip `wag` credentials and leave them to session-based tests. The endpoint with this limit is the Claude Managed Agents validation endpoint for OAuth credentials.